A script answering an MCP server's request for input in Claude Code needs to know who is asking and what the request says. It finds the server in `mcp_server_name` and the prompt text in `message`. Depending on the request, it may also find `mode`, `url`, `elicitation_id` and `requested_schema`, all of which are optional. These fields, together with the common ones every hook gets, make up the JSON input of the `Elicitation` hook event.